**`not_available`: gone from rows, kept as a filter**

`"not_available"` was the `inference_geo` value that Claude's legacy Usage and Cost API gave to usage with no geo. The beta Usage and Cost Analytics API returns `null` there, though `inference_geos[]=not_available` still matches those rows. Usage with no tier changes from `service_tier: "standard"` to `null`. The default workspace moves the other way, from `workspace_id: null` to its real ID. Claude Enterprise integrations using an Analytics API key are the exception and get `null` for `workspace_id` and `api_key_id`.